The comps-analysis skill, in Anthropic's anthropics/financial-services repository, states where its comparable company analyses fit. It lists six good uses: public company valuation (M&A, investment analysis), benchmarking performance against industry peers, pricing IPOs or funding rounds, identifying over- or under-valued outliers, supporting investment committee presentations and creating sector overview reports. It also names five cases for which it is not ideal: private companies without comparable public peers, highly diversified conglomerates, distressed or bankrupt companies, pre-revenue startups and companies with unique business models.